**Q: I thought an agent loop is done as soon as Claude replies with plain text. What if the answer is supposed to come through a tool instead?**

Then plain text isn't the finish signal. The Python `run_task()` loop in the Claude Cookbook's latency optimization guide finishes when the model calls a terminal tool, one that records the answer. A reply with no tool call earns one reminder message, and a second such reply ends the task with nothing recorded. `uses` holds the reply's `tool_use` blocks, `nudged` starts as `False`, and `desk_agent` is the notebook's own module:

```python
recorder = next((b for b in uses if desk_agent.is_terminal(b.name)), None)
if recorder or (nudged and not uses):
    break
if not uses:
    nudged = True
    reminder = {"type": "text", "text": desk_agent.NUDGE_MESSAGE}
    history.append({"role": "user", "content": [reminder]})
    continue
```